Code that sets a thinking budget by hand through `budget_tokens` is written for the manual approach of earlier models such as Claude Opus 4.5, known as extended thinking. After a migration to Claude Opus 5.6, the amount of thinking is the model's own decision, guided by the effort parameter, and thinking is always on. The name for this is adaptive thinking. A Claude API request with no effort value also changes in the move, from a default of `high` on Opus 4.5 to `medium` on Opus 5.6.